**Telling Claude that a browser action failed**

When your application tries a click or navigation that Claude requested through the Messages API and the action fails, Claude needs to hear about it. Answer the call with four things in place: a text explanation of the failure, the toolset name echoed as `browser`, the error flag set, and the tab-reporting `browser_state` block left out. This is the standard error `tool_result` with `is_error: true`, as used by the browser use tool, `browser_toolset_20260801`.

```json
{
  "type": "tool_result",
  "tool_use_id": "toolu_013h2Q55HcNwVyapSpy2s5ZG",
  "toolset_name": "browser",
  "is_error": true,
  "content": "Error: javascript_exec is not enabled in this environment."
}
```